The night before an investment committee meeting, a venture partner needs to go back to the company lists his team assembled in Claude, check what is in them, pick out the relevant entries and take the data out for colleagues.

If those lists are tables in Grasp, the private-market research connector in the Claude marketplace, six tools cover reading, querying and exporting. `grasp_list_tables` lists tables and `grasp_describe_table` describes one. For the contents there are `grasp_get_table` and `grasp_get_table_rows`. To narrow things down, the connector offers `grasp_query_table`, and `grasp_export_table` handles the export. Grasp's listing counts the ability to "query and export exhaustive data tables" among the connector's uses. The partner's evening maps onto those tools in order: list the tables, describe the right one, read its rows, query it and export it.